**Listing a plugin that has its own GitHub repository**

To offer a Claude Code plugin hosted at `your-org/formatter` on GitHub, the marketplace entry identifies the repository in `owner/repo` form through `repo`. A maintainer may add `ref` to choose a branch or tag and `sha` to pin a commit, but neither is required. The inner `source` key selects the type that accepts these fields, `github`:

```json
{ "name": "formatter", "source": { "source": "github", "repo": "your-org/formatter", "ref": "v2.0.0", "sha": "a1b2c3d4e5f6a7b8c9d0e1f2a3b4c5d6e7f8a9b0" } }
```